**Telling a real prompt cache problem from a harmless one**

On the Claude API, not every cache miss signals a defect. Batch requests running concurrently can miss without anything in the prompt being wrong, and a cache with healthy reads should be left as it is. The pattern worth fixing is content that varies per request placed ahead of the cached boundary, known as the cache breakpoint. Relocating that changing material into the user turn resolves it.